`claude plugin tag` is a Claude Code subcommand that was added in version 2.1.118 on April 23, 2026. It created release git tags for plugins and performed version validation as part of doing so. The command is aimed at people who release plugins, and it runs from the command line as a subcommand of `claude plugin`.

```bash
claude plugin tag
```